Why should the certificate authority (CA) behind a self-issued proxy certificate serve one Claude Enterprise MCP tunnel and nothing else? The answer is impersonation. Picture a person who already holds one of the tunnel's connect tokens. If that person can also obtain a certificate for the tunnel domain, such as `abc123.tunnel.anthropic.com`, from the same CA, they can pose as your proxy. A CA dedicated to the tunnel is therefore required when you pick the "Your own server certificate" option.